Gathering problems around one Model Context Protocol (MCP) sub-topic or context, without assuming that each deserves a proposal (a SEP) or another community artifact, is a recognized activity in MCP governance. Community members with similar interests do it by discussing the topic and sharing what they know. SEP-1302, the proposal created on 2025-08-05, calls the body that hosts this activity an Interest Group, abbreviated IG.